**Redirecting Claude mid-response in Python (Agent SDK)**

Order matters when a Python Claude Agent SDK application stops a response and asks something else. First stop the response, then wait for its `ResultMessage`, and only then send the new message through `client.query()`. Any `receive_response()` loop reading the stopped response finishes at that `ResultMessage`, which gives you the signal to continue. The stopping step is `await client.interrupt()`, called on the `ClaudeSDKClient` that runs the session:

```python
await client.interrupt()
async for message in client.receive_response():
    if isinstance(message, ResultMessage):
        print(f"Interrupted response finished: {message.subtype}")

await client.query("In one sentence, what is a prime number?")
```